Hours into a coding session on the Claude API, the early turns can give way to a model-written summary produced on the server. This is compaction. The summary has to be generated, so for latency the thing to control is the turn on which that wait falls. There is a quality risk as well: the model's view of the conversation changes, and an eval should confirm that it still recalls what the task needs from the replaced turns.